**Using Adobe, Atlassian, Box, or Notion from a Claude conversation**

Working in tools like Adobe, Atlassian, Box, and Notion is possible next to a Claude conversation or in full screen, with the tool open as a full app. The user can do the work directly or ask Claude to make changes alongside them. Anthropic made this available from November 10, 2026, through Claude's interactive connectors.